**Pre-mortem: ways the account-level setup of a Bedrock EFS platform could go wrong**

Imagine that our launch of Enterprise Frontier Safeguards (EFS) for customers on Amazon Bedrock has failed, and work backward. EFS keeps retained prompts and responses in customer-controlled storage. As a platform, we serve Claude to our own end customers and give each EFS customer a separate Bedrock project in our AWS account, linked to a user profile that identifies them to Anthropic.

**Failure 1: someone enabled EFS for the whole account or AWS Organization.** That defeats the per-project isolation that lets Anthropic separate one end customer's issue from the rest. Requests that don't name a linked project can also fail with a 400 error. Prevention: EFS goes only on the projects of eligible end customers, and we attest to each customer's eligibility separately.

**Failure 2: the account inherited EFS when our AWS Organization enrolled.** Prevention: after approval, opt the account out of EFS and Enterprise Data Controls, then enroll as a platform.

```bash
aws bedrock put-trusted-access-program-account-enrollment \
  --program-identifier anthropic-efs --opt-in disabled --region us-east-1

aws bedrock put-trusted-access-program-account-enrollment \
  --program-identifier anthropic-edc --opt-in disabled --region us-east-1

aws bedrock put-trusted-access-program-account-enrollment \
  --program-identifier anthropic-efs-platform --opt-in enabled --region us-east-1
```

**Failure 3: the opt-outs ran in the wrong account.** The two `disabled` commands turn off EFS and Enterprise Data Controls for the account, and that could end its zero data retention too. Prevention: the account for customer traffic must not be one with zero data retention, and it must not be one that has EFS for our own traffic.